**A guessed version string breaks every call**

An engineer who maintains a nightly log exporter for a university reads its API version from an environment variable. A colleague sets the variable to a date that looks current, and the next morning every call to Claude Platform's Compliance API has failed with HTTP 400 `invalid_request_error`:

```text
anthropic-version: "2026-10" is not a valid version
```

This message means the `anthropic-version` request header was either empty or held a value that is not an available API version. All Compliance API endpoints return it, which explains why the whole job failed and not one step of it.

The message repeats the value that was sent, so the quoted text shows what the exporter put in the header. The engineer replaces the variable with an available API version, sends it on every request, and resends the failed calls.